Before recommending a build-without-code tool to members scattered over several continents, the coordinator of an international small-business network asks how widely it is actually used. For ChatAndBuild, an AI-powered no-code app development platform built on the Claude Platform, Anthropic's customer case study gives two numbers: 140,000 users, spread across 111 countries. Those users create AI applications by describing them in natural language, with no coding experience needed. The coordinator can pass on both figures as the counts that Anthropic's case study reported when it was written. The user count also matters elsewhere in the same case study, because ChatAndBuild based its revenue projection for user-created AI agents on those 140,000 users.